Automatic user provisioning and API-created invites don't go together in Claude Enterprise. Once an organization's identity provider adds users on its own, whether by JIT or by SCIM, the Admin API no longer serves as a way to invite people. A team planning an HR integration should therefore find out how the organization provisions users before writing any code around `POST /v1/organizations/invites`, the endpoint that such organizations cannot use.